`/pre-meeting` is the skill in Anthropic's Claude for Financial Advisors plugin that builds a prep document for a client review. The document has seven parts: a snapshot, relationship signals, open items, a portfolio review, planning topics, an agenda and talking points. Like the plugin's other skills, it pulls from whichever connectors are live and accepts pasted or uploaded material when a system isn't connected.